**`skipWebFetchPreflight` (Claude Code setting)**

`skipWebFetchPreflight` set to `true` skips the WebFetch domain safety check, which sends each requested hostname to `api.anthropic.com` before fetching. The key is unset by default, so the check runs. It can go in any settings file and suits environments that block traffic to Anthropic, such as Amazon Bedrock, Google Cloud's Agent Platform or Microsoft Foundry deployments with restrictive egress. Once the check is skipped, WebFetch attempts any URL without consulting the blocklist. Pair the key with `WebFetch` permission rules if domains need restricting.

```json
{
  "skipWebFetchPreflight": true
}
```